A debate-club practice tool prints the object returned when a round starts, expecting to find the motion that it just sent. The motion isn't there, and the developer suspects it was dropped. Nothing was lost: Claude Managed Agents (beta) does not echo `initial_events`, the events supplied at session creation, on the create response. They are read back from the session's event list. In Python:

```python
seeded_session = client.beta.sessions.create(
    agent=agent.id,
    environment_id=environment.id,
    initial_events=[
        {
            "type": "user.message",
            "content": [{"type": "text", "text": "Argue for four-day school weeks."}],
        },
    ],
)
for event in client.beta.sessions.events.list(seeded_session.id):
    if event.type == "user.message":
        for block in event.content:
            if block.type == "text":
                print(block.text)
```

The loop keeps `user.message` events, walks each one's `content`, and prints the text blocks. Seeded events are persisted before the create call returns.